Empty, error and loading states are the first things to request from Claude before the build of a Claude Design prototype starts. Data extremes belong in the same preparation: ask how the screen behaves when there is very little data, and when there is far more than you expect. Having these cases designed makes the prototype easier to build from in Claude Code.